**Q: I switched providers, and now resuming an older Claude Code session asks for confirmation. My scripted `claude -p --continue` just stops. Is that expected?**

Both behaviors are expected. Claude Code 2.1.359 (January 5, 2027) changed `--continue`, `--resume` and the `/resume` command to ask before continuing a session from another provider.

With `-p`, Claude Code doesn't ask and stops instead. That explains your script: the session it tried to continue came from your previous provider. If you want to pick that session up, use `--continue`, `--resume` or `/resume` without `-p`, where Claude Code asks you before continuing.